Can a deleted key for the Claude Compliance API be brought back? It cannot, whether it is a Compliance Access Key (`sk-ant-api01-...`) or an Admin API key (`sk-ant-admin01-...`), and a new key has to be created. Disabling is different, since a disabled key can be turned back on. A client that keeps sending a key in either state receives 401 Unauthorized, with `error.type` set to `authentication_error` and the message `API key has been deactivated.`